**I'm just getting started with sessions on Claude Models on Google Cloud (Anthropic managed). They have events, resources, threads... how many permissions do I have to learn?**

Six, all Google Cloud IAM permissions starting with `sessions.`. Three of them authorize one route each:

- `sessions.create`: `POST /v1/sessions`
- `sessions.list`: `GET /v1/sessions`
- `sessions.delete`: `DELETE /v1/sessions/{session_id}`

The other three also cover what sits under a session. `sessions.get` reads the session along with its events, resources and threads. `sessions.update` updates the session, sends events, and adds, changes or removes resources. `sessions.archive` archives either the session or one of its threads.

`roles/claude.viewer` holds just `sessions.get` and `sessions.list`. Both `roles/claude.user` and `roles/claude.admin` hold all six.